**Q: TypeScript complains when I pass `'max'` as the effort level to `applyFlagSettings`. I take it the Claude Agent SDK doesn't support max effort there?**

The runtime supported it all along at that point; the gap was in the type. Version 0.3.214 of the Claude Agent SDK for TypeScript updated the TypeScript type of `applyFlagSettings({effortLevel})` to accept `'max'`, a value the runtime already handled. On 0.3.214 or later, this argument type-checks:

```ts
applyFlagSettings({effortLevel: 'max'})
```

If your compiler rejects `'max'`, check which SDK version is installed, because the type in releases before 0.3.214 did not include that value.